**Finding which Claude Code session launched a script**

A script or external tool started by Claude Code can tell which session it belongs to without any setup, because Claude Code places the session ID in the subprocess environment. This happens for Bash tool commands, PowerShell tool commands, hook commands, and stdio MCP servers. In the first three, the ID equals the `session_id` field of the hook JSON input and changes when you run `/clear`. The variable to read is `CLAUDE_CODE_SESSION_ID`.

```powershell
echo $env:CLAUDE_CODE_SESSION_ID
```